Log Search is the capability of the Sumo Logic plugin for Claude that runs Sumo Logic queries against a connected environment. Its queries support three features: time-range filtering, aggregation and auto-parsing. The plugin, which is listed in the Claude marketplace, carries out these searches through a single tool whose name is `log-search___runLogSearch`.